**Where launch-your-agent places the rubric**

launch-your-agent, a Claude Code skill for building on Claude Managed Agents, puts the Outcome rubric in the session kickoff and keeps it out of the agent's system prompt. The rubric is the list of criteria that a run is graded against, and the kickoff is the `user.define_outcome` event that starts the run. Because updates to an agent create a new version, this placement makes later sharpening of the rubric free, with no agent version bump.